# Choosing between the beta and non-beta files and skills clients in Rust

The Anthropic Rust SDK exposes files and skills twice: as `client.files()` and `client.skills()`, and as `client.beta().files()` and `client.beta().skills()`. Each pair shares its method names, parameter types and endpoints. The difference lies in the return types, which carry a `Beta` prefix on the beta side.

**If your code handles file metadata,** decide which type it should hold. The beta client returns `BetaFileMetadata` from `upload(FileUploadParams)` (`POST /v1/files`) and `retrieve_metadata(FileRetrieveMetadataParams)` (`GET /v1/files/{file_id}`), where the non-beta client returns `FileMetadata`. The beta `list(FileListParams)` (`GET /v1/files`) gives `Page<BetaFileMetadata>`, and the beta `delete(FileDeleteParams)` (`DELETE /v1/files/{file_id}`) gives `BetaDeletedFile`.

**If you only download file content,** the return type does not depend on the choice. `download(FileDownloadParams)` calls `GET /v1/files/{file_id}/content` and returns `ByteStream` on both clients.

**If you manage skills,** the beta client returns `BetaSkill` instead of `Skill` from `create(SkillCreateParams)` (`POST /v1/skills`) and `retrieve(SkillRetrieveParams)` (`GET /v1/skills/{skill_id}`). Its `list(SkillListParams)` (`GET /v1/skills`) returns `Page<BetaSkill>`, and its `delete(SkillDeleteParams)` (`DELETE /v1/skills/{skill_id}`) returns `BetaDeletedSkill`. Those four methods are the full set, and `update` is not among them.

**If you need the content of a skill version,** use the beta client. `client.beta().skills().versions().download(VersionDownloadParams)` sends `GET /v1/skills/{skill_id}/versions/{version}/content` and returns a `ByteStream`. The non-beta `client.skills().versions()` has no `download` method, so the versions sub-clients are not exact mirrors of each other.